**Briefing: what the metrics-review skill asks of a written review**

*Subject.* The metrics-review skill belongs to Anthropic's product-management plugin, which is designed primarily for Cowork, Anthropic's agentic desktop application, and also works in Claude Code. It is invoked like this, with a time period or metric focus as the argument:

```
/metrics-review $ARGUMENTS
```

*Opening.* The skill tells Claude to begin with the "so what", the single most important thing in the review. The summary should stay tight enough for a reader to get the essential story in 30 seconds.

*Format.* The metric scorecard goes in a table, and the review uses clear status indicators.

*Context.* Absolute numbers with no context are useless in the skill's view. It instructs Claude always to show comparisons: against the previous period, against the target, against a benchmark.

*Explanations.* Attribution calls for caution. Correlation is not causation, and a review that reports a change should admit uncertainty about why it happened. Minor fluctuations are treated as noise, so discussion centers on the changes that are meaningful.

*Misses.* Reporting that a metric fell short of its target is not enough. The skill directs Claude to recommend what to do about the shortfall.

*Test of usefulness.* Metrics reviews are meant to drive decisions. The skill states the standard this way: "If the review does not lead to at least one action, it was not useful."